Data freshness in the Claude Code Analytics API is bounded by a delay of up to 1 hour. Metrics become available within that window, and the delay exists for consistency. A query to `/v1/organizations/usage_report/claude_code` for the current day may therefore not yet reflect Claude Code sessions, commits or token usage from the most recent hour.